With no session ID on the command line, `claude --teleport` shows a session picker, and Claude Code needs a claude.ai sign-in to fill it. Stale account details, an API key, or a Console sign-in can produce an error there, which `claude auth login` followed by a retry addresses. The wording depends on the version. Releases older than v2.1.328 displayed `Error loading Claude Code sessions` or `Couldn't load Claude Code sessions`, and from v2.1.328 the picker says `Couldn't load cloud sessions`.